For speed, a developer on a crossword-publishing tool fires off all of Claude's shell requests at once, each in a separate process, and posts each answer as it finishes. When one reply asks to create a folder, enter it and write a puzzle file there, the file lands in the wrong place.

A single Claude response can hold several `tool_use` blocks for the bash tool (`bash_20250124`), which the Claude API calls parallel tool use. The name describes how the requests arrive, and two rules govern how to answer them. First, the application runs the commands in order, inside the same bash session, so each one sees the state left by the one before. Second, it collects all the resulting `tool_result` blocks and returns them together in one `user` message rather than spreading them over several.